`domino-ai-gateway` is a component of the Domino Data Lab plugin in the Claude marketplace. It covers access to external LLM (large language model) providers through Domino AI Gateway. The plugin's listing describes Domino AI Gateway as "a secure proxy with centralized API key management, usage monitoring, and compliance." The providers it supports include OpenAI, AWS Bedrock, Azure OpenAI, and Anthropic.